Halfway through a Claude Academy lesson shown inside her Claude chat, Priya, a paralegal, typed a long answer into an exercise, jumped to the next lesson, and came back to an empty box.

That display is the interactive card of the Claude Academy connector, and clearing is expected: whatever she types in an exercise disappears when she changes lessons or closes the card. An answer worth keeping should be copied out first.

Most exercises run in the card when Claude is used in a recent version of the desktop app, or a recent version of Chrome on a computer. Where an exercise can't run, the card links to it on academy.claude.com. Some activities always take place outside the card: watching videos, taking quizzes and quick checks, and reading members-only lessons.